**What a sponsor learns from a serious adverse event report**

To give the sponsor a full account of a serious adverse event, a site identifies the participant by study ID, initials, age and sex, then states the event term, its start and stop dates and its outcome. The site classifies the event by the seriousness criterion it met, its Common Terminology Criteria for Adverse Events (CTCAE) grade, its relationship to the intervention and whether it was expected. Action taken with the intervention, concomitant medications and procedures, and the investigator's narrative of the clinical course round out the account. Anthropic's clinical trial protocol skill collects these items as the SAE report form.